Content edits to a Claude-powered app only fix eval failures that the edited content causes. Once the obvious missing facts are in, more and more of the remaining failures come from elsewhere: grading mistakes, harness breakage, how the material is organized, or run-to-run randomness. A developer recognizes this point when two or three successive rounds of promising changes leave the test score no higher than noise can explain. In the `/claude-api hillclimb` workflow, which tunes an app against a fixed eval, that pattern is the stall signal, and it means content iteration should stop.